The Remote connector is an entry in the Claude marketplace on claude.com, where it appears with an "Add to Claude" option. Its listing sums it up as a way to "connect any AI to your Remote employment infrastructure." The listing calls the connection Remote MCP and describes Remote itself as an operator of global employment, including contracts, payroll and time off.